**A firewall allowance for the cloud resolver stops sandboxes from starting**

*We've long had a rule letting workloads query our cloud provider's resolver. Could it clash with self-hosted Claude Managed Agents sandboxes on Kubernetes once we move to `gateway` egress?*

It can. With `egress.mode` in `cma-values.yaml` set to `gateway` or `closed`, every sandbox tries these cloud DNS addresses on TCP port 53 at startup and won't start if it connects to one:

- Google Cloud: `169.254.169.254`
- Amazon VPC: `169.254.169.253` and `fd00:ec2::253`
- Azure: `168.63.129.16`

If your network policy or host firewall rule is what opens a tested address, exclude the sandboxes from that rule. The `worker` container's log tells you which address was involved: it prints `refusing to start: this pod can still reach` and then the address.